**Q: I'm new to this. My MCP tool lists a lot of records. Which inputs let the caller fetch them a chunk at a time?**

That technique is pagination, and it needs two inputs, `limit` and `offset`. For tools that list resources, the mcp-builder skill's Node/TypeScript guide in anthropics/skills (for projects already on v1 of `@modelcontextprotocol/sdk`) defines them with the Zod validation library:

```typescript
const ListSchema = z.object({
  limit: z.number().int().min(1).max(100).default(20),
  offset: z.number().int().min(0).default(0)
});
```

`limit` is the maximum number of results to return. It must be an integer from 1 to 100 and defaults to 20. `offset` is the number of results to skip, an integer of at least 0 that defaults to 0.